# Worked example: can a drawing load a chart library?

In Claude Desktop on third-party (3P) 19.9903.0 or later, Claude can draw charts, diagrams, and question forms in a conversation. No approval prompt appears, and each drawing is shown in a frame that the app serves itself. Suppose a drawing needs a library from `cdn.jsdelivr.net`.

**Check the version.** A drawing's frame has no network access before 20.3155.0. From that version, a drawing can load code libraries, map data, and fonts from six public sites: `cdnjs.cloudflare.com`, `cdn.jsdelivr.net`, `unpkg.com`, `esm.sh`, `fonts.googleapis.com`, and `fonts.gstatic.com`.

**Check `allowedEgressHosts` and the firewall.** The site must be allowed by an entry in that list that isn't an object, for example `"*"`. The perimeter firewall has to allow the site as well.

**Check the special cases.**

| Configuration | Result |
|---|---|
| No list, task or chat | No site is reached |
| No list, Code session on a device whose only configuration is the local configuration file | All six can be reached |
| `disableNonessentialServices` is `true` | The drawing works but reaches no site |

**Consider links.** When the user clicks in a drawing, it can open a web link without asking, and the link's address can carry text from the conversation to that site. The app still asks first when there was no click, and for some links, such as an address of about 150 characters or more. Versions before 19.28495.1 ask about every link in a drawing, except in a project chat.

To turn drawings off, add `mcp__visualize__show_widget` to `disabledBuiltinTools`. Setting `disableNonessentialServices` doesn't turn them off.